Does a settings viewer need two parsers? A developer at a publishing house is building one screen that displays Claude's Slack configuration at both the workspace level and the channel level, and she hopes to share the rendering code.

She can. In the Claude Tag API, in beta for Claude Enterprise organizations only, a channel object holds the channel's IDs, its settings and their sources, and when it was set up and last changed. A workspace object has the same fields.

The differences in the JSON are two:

| Object | `type` | Contents of `slack` |
| --- | --- | --- |
| Channel | `slack_channel` | `workspace_id`, `channel_id` |
| Workspace | `slack_workspace` | `workspace_id` only |

The values under `slack` are Slack's own IDs. Her component can switch on `type` for its heading and must not expect `channel_id` on a workspace object.